**Too many redlines to scroll through. Can Claude show every proposed contract change in one place?**

Ask Claude for a comparison table. After it has marked up the contract, have it lay out each item with the other side's original term, the change you're requesting, and the business impact, sorted by priority. For example:

```
Create a comparison table showing their original terms, our requested changes, and business impact for each item. Organize by priority so I know what to push hardest on and where we can be flexible.
```

The table puts all proposed changes in a single view, and the priority order shows you which points to press hardest and which leave room to give.